`include_archived` is an optional Boolean argument on the Anthropic Terraform provider's `anthropic_beta_memory_stores` data source, which lists memory stores. Its default is `false`, meaning archived stores are excluded from the results unless you ask for them. With the value `true`, archived stores are included in the returned `items` list.

```hcl
data "anthropic_beta_memory_stores" "with_archived" {
  include_archived = true
}
```